Before sending the request that opens a Claude Managed Agents session, a developer should settle four questions that cannot be reopened. Should the agent keep working while tool calls run? Does it need credentials from a vault? Will it use a memory store? Could a spending cap be wanted? The answers go, in that order, into `async_tools` and `vault_ids` (both create-only), `resources` (memory stores cannot come later through `resources.add()`), and `budget` (changeable or removable afterward, but impossible to add).